Three people maintain a ferry operator's timetable assistant: one writes Python, one writes Rust, and one works only in a terminal. They are debating whose tooling has to be used to get a folder of announcement-writing instructions to Claude. Any of them can do it, since a custom Agent Skill (a `SKILL.md` file plus scripts and resources) reaches a workspace on the Claude API in three forms.

- **Directory:** the Python SDK has `files_from_dir()`, the Rust SDK has `Upload::from_dir()`, and the CLI has `ant apply`.
- **Zip archive:** the bundle is sent as one file.
- **Individual file objects:** each is identified by the file name attached to it, through the `;filename=` suffix in cURL or the file name arguments in the SDKs.

The Python helper is imported and pointed at the folder:

```python
from anthropic.lib import files_from_dir

files = files_from_dir("announcement_skill")
```